**Splitting one giant instruction file**

Anneke runs a two-person startup and has stuffed everything into one long prompt for Claude Code: naming conventions, deployment steps, pasted database rows, and a plea to lint after changes. It is hard to maintain and she wants a cleaner arrangement.

Claude Code has a separate extension for each kind of problem:

- **CLAUDE.md** handles always-on context.
- **Skills** handle on-demand knowledge and workflows.
- **MCP** handles external connections.
- **Subagents** handle isolation, working in their own context.
- **Hooks** handle automation at lifecycle events.

Real setups combine these according to the workflow. Anneke can put project conventions in CLAUDE.md, write a skill for the deployment workflow, connect to the database through MCP in place of pasting rows, and add a hook that runs linting after every edit. A subagent suits tasks that read many files, since only a summary returns.